**Q: Some requests from our self-hosted Claude Managed Agents server lack the `anthropic-managed-agents-session-id` header. Bug?**

Not necessarily. That header and its two companions, `anthropic-managed-agents-agent-id` and `anthropic-managed-agents-environment-id`, go out only on model calls, and only when the Claude API is the inference provider, the service that answers those calls.

Two cases never carry them. Under any other inference provider, the server doesn't send the headers at all. The periodic checks in which the server asks the Claude API whether its credential is valid also carry none of the three.

When the provider is the Claude API and `ANTHROPIC_BASE_URL` names a proxy or gateway, the headers on model calls go to that proxy or gateway, so you can expect to see them there.